Lena is testing a counter pane from a Claude Code mod, a plugin whose code draws interface in the terminal. Her first window shows 4. She opens a second local session, presses its button three times, and returns to the first window to press once. The number jumps to 8, and she wonders whether she has found a bug.

The jump is the intended result. Local sessions running the mod share one `$.store`, and the button's `onPress` callback begins by reading it with `Number((await $.store.get('count')) ?? 0)` before saving that number plus one. Because the press builds on what the store holds at that moment, it shows and saves a count that includes the second session's three presses: 4, plus 3, plus 1. The read and write aren't atomic, so a press elsewhere that lands between the `get` and the `set` would still be lost.